**I guessed that project usage in Claude's Analytics API would sit in a `projects` path directly under `analytics`, the way `users` does. Is that right?**

No, the path has two more segments than that. The endpoint is named Get Chat Project Usage, and among the Claude API's organization Analytics endpoints it is nested under `apps/chat`:

```
GET /v1/organizations/analytics/apps/chat/projects
```

It returns per-project activity for a given day, and it uses cursor-based pagination, so the results arrive in pages that you step through with a cursor. Your guess follows the pattern of other endpoints such as `/v1/organizations/analytics/users` and `/v1/organizations/analytics/skills`, which do sit directly beneath `analytics`, but chat projects do not.